**What comes back after creating an environment**

An identifier such as `env_011CZkZ9X2dpNyB7HsEFoRfW`, with its `env_` prefix, names an environment in the Claude API. It arrives in the `id` field of a 200 response from the beta `POST /v1/environments` call. Alongside it are `name`, `description`, `metadata` and `config`, the timestamp fields `created_at`, `updated_at` and `archived_at`, and possibly `scope`, which the response may omit. The whole object is marked `"type": "environment"` and is called `BetaEnvironment`.